**Q: We're debating whether to bolt agents onto our existing processes or rebuild around them. What has BCG seen with its clients?**

Boston Consulting Group (BCG) reported in Anthropic's 2026 State of AI Agents report that its clients succeed and realize P&L (profit and loss) impact faster when they focus on transforming their systems end-to-end with agents at the center, rather than as a tack-on to legacy processes. It said the underlying AI models are racing ahead while legacy technology and processes in the enterprise lag behind. BCG added that AI transformation must serve a business strategy, with the business challenges to solve as a North Star. On timing, it said: "If 2025 was the 'year of agents', 2026 will be the year we start to put them to work."